The repository-specific rules in REVIEW.md, from Anthropic's anthropic-sdk-rust repository, flag several further patterns in hand-written Rust as "Important". These include code outside a feature that names what the feature brings, a doc block marked `ignore`, and a helper that a `match`, a standard trait or a generated method already covers. The list continues with a `From` that can fail or drops data unsaid, a new `macro_rules!` in `src`, and an error type with a variant that the function cannot return.